**Q: I'm new to betas on the Claude API. How do I actually turn on the one that lets me change tools between turns and keep my prompt cache?**

You send a header with your API requests. Anthropic's changelog entry of July 24, 2026, which announced the beta for adding or removing tools mid-conversation, names this one:

```
mid-conversation-tool-changes-2026-07-01
```

Copy the name exactly, including the date at the end, which is `2026-07-01` and differs from the announcement date. At announcement, the beta was on Claude Fable 5, Claude Mythos 5, Claude Opus 5, and Claude Opus 4.8, so send the header on requests to one of those models.